**Will changing `tool_choice` affect a container?**

A developer running data analysis through the Claude API changes `tool_choice` between requests, which invalidates the messages level of the prompt cache. That invalidation applies to the cached prompt only and is not a statement about the container where code runs. The reverse holds as well, since container state does not determine what the prompt cache holds. For the code execution tool, container state and the prompt cache are independent of each other.